Archaeologists on a summer dig dictate notes and upload trench photos to one long-running agent session. Their developer, who hosts Claude Managed Agents on the institute's own server, wants to know what could end such a session for good.

Two byte limits can permanently end a very long or large session. `limits.max_event_read_bytes` caps how much of one thread's events the server reads into memory, and a turn that reads a larger thread ends the session. `limits.max_model_request_bytes` caps the messages that one model call can hold, and the session ends if dropping images and PDFs and then summarizing doesn't make them fit.

The defaults are `0` (derived from the container's memory limit) for the first and `67108864` (64 MiB) for the second. A developer who moves either one off its default should use a value of at least 1 MiB.